# Worked Example: "Set a Reminder for 24 Hours from Now"

This example uses the reminder project in the Claude Academy course "Claude with Google Cloud's Vertex AI", where Claude is given custom tools, meaning capabilities that a developer builds for Claude to call. The course describes the limitations below for Claude generally, without naming a model version.

**The request.** A user types, "set a reminder for 24 hours from now."

**What happens without tools.** Two obstacles stand in the way, even though the request is simple. The phrase "24 hours from now" is measured from the current time, and Claude does not have the exact time on its own. At most it might know the current date. The second obstacle would remain even if Claude produced the correct target date: it has no way to create the reminder.

**Step 1: establish "now."** The "get the current date time" tool supplies both the current date and the exact time. With that result, the word "now" in the request has a definite meaning.

**Step 2: find the target moment.** The "add duration to date time" tool adds the 24 hours to the date and time from step 1.

**Step 3: create the reminder.** The "set a reminder" tool is the mechanism for setting up future notifications that Claude otherwise lacks. Here it is used for the moment calculated in step 2.

**Which tool removes which obstacle.** The tool in step 1 resolves the unknown starting point. The tool in step 3 resolves the missing ability to act. Dropping the first leaves "24 hours from now" undefined, and dropping the last leaves a calculated time with no notification attached.